`HasUserProfileId` is the CloudFormation condition that selects the external ID in the trust policies of the transcripts and review roles for a customer-held Amazon S3 bucket in Claude Platform's Enterprise Frontier Safeguards (EFS). The external ID is a string that Anthropic must present when it assumes either role. With a user profile ID set, the string is `anthropic-efs:${OrganizationId}:${UserProfileId}`. Without one, it is `anthropic-efs:${OrganizationId}`.

```yaml
sts:ExternalId: {"Fn::If": [HasUserProfileId, {"Fn::Sub": "anthropic-efs:${OrganizationId}:${UserProfileId}"}, {"Fn::Sub": "anthropic-efs:${OrganizationId}"}]}
```